**Q: I'm new to this. I followed the steps, signed in, and Claude now shows my remote MCP server as connected. What can I actually do with it?**

You can put the server's tools to work in your Claude conversations. A remote MCP (Model Context Protocol) server is hosted on the internet and exposes tools that Claude can use to perform tasks on your behalf. Three uses are worth trying: automating tasks, accessing external data, and integrating Claude with workflows you already have. What is possible depends on the tools your particular server exposes. You control which of them Claude may use: go to the Connectors settings, click the connected server, and enable or disable specific tools there.